"We pay twice a month," the owner of a small bakery tells Claude while setting up a pay run. His last period, though, ran the 1st through the 14th, and he wonders why Claude comes back with a question about it.

The payroll-prep skill in Anthropic's Small Business plugin warns that biweekly and semimonthly pay get mixed up constantly. Biweekly means every two weeks, which is 26 runs a year. Semimonthly means the 15th and the last day of the month, which is 24 runs a year. The skill covers the baker's exact case: when an owner says "twice a month" and the last period ran the 1st through the 14th, Claude should ask rather than assume. So Claude asks him which of the two schedules the bakery really uses before it pulls any hours.